**Q: Claude's side panel has tabs for MCP App views. I only closed my connector's tab, not the panel. Why is `preferredDisplayMode` now ignored?**

Where the side panel shows views as tabs, closing the last tab of your connector's views counts as the user closing your view, just as closing the whole panel on one of your views does. A view is one rendered instance of your app's UI. From then on, views from your connector that set `preferredDisplayMode` to `fullscreen` stay in that conversation and don't move to the panel by themselves.

This lasts until the user reloads the page or opens one of your connector's views with the expand button, which is the icon Claude shows above an inline view.